**One canvas per lesson: how the lesson-plan skill produces editable pages**

Anthropic's GitHub repository anthropics/k12-teacher-skills holds the agent skills included with Claude for Teachers. One of them, `k12-lesson-plan-creation`, builds classroom-ready, standards-aligned lesson plans. Its file `rendering/claude-artifact.md` applies when step 5b of the skill has found a Design type. In that case Claude is told to make a single Design canvas for the lesson. The canvas holds US-Letter pages that the teacher edits in place in Claude and exports as a PDF for printing.

The content comes from `lesson.json`. Everything in a document must end up in its Claude Doc or on its Design pages, and wording shared between documents is copied word for word. The blocks in `lesson.json` describe what a thing is and leave its appearance open. An answer box means only that the student needs room to write, so Claude may design it in whatever way serves the page.

Each document gets its format from what it needs, whatever it is called. Notes, a prep sheet or a plan an adult reads can be a Claude Doc, because exact format and style don't matter to that reader. A worksheet students write on, or a sheet an adult fills in by hand, becomes Design pages. The test is whether element placement, spacing, font size or blank space matter, or whether the document must print exactly as laid out.

The file treats these pages as real classroom handouts and asks that they be warm, visual and instantly clear about what to do first. Young readers get big, friendly type, the rule or big idea gets a place of honor, and students get open room to write. When the teacher has named a language, a home-language gloss goes beside key words. Color, illustration, picture cues and emoji are all welcome.